# Panther's Path to Claude, Stage by Stage

Anthropic's case study of Panther, a small cybersecurity company in North America that builds a cloud security monitoring platform, can be read as four stages.

**The remaining problem.** Detection engineering had helped tame alert noise, founder Jack Naglieri said, yet teams were still analyzing massive volumes of security signals at human speed. He argued that traditional automation keeps to predetermined paths, whereas AI agents can adapt, learn and decide using an environment's broader context and history.

**The evaluation.** Panther assessed multiple AI models before selecting Claude. Naglieri pointed to its creativity and reasoning in security rule writing, alert triage and analysis, and to its contextual grasp of complex security scenarios. Panther assigned sophisticated analysis to Claude 3.5 Sonnet and simpler summarization to smaller models like Haiku, a split that Naglieri said helped optimize costs.

**The launch.** Using the Claude Platform with AWS as partner, Panther released AI capabilities powered by Claude in Amazon Bedrock. Security teams could then bring Claude's reasoning straight into detection and response workflows.

**The plan.** At the time of the case study, Panther planned to incorporate Claude into more vertical use cases within the security team, including rule writing. Naglieri stated the underlying belief: "We believe a multi-agent security monitoring platform can reduce the overall mental load of running a security operations program while improving alert quality, triage time, and proactive identification of suspicious patterns across your Enterprise."